# Questions and answers: who uses Windsurf, and what it means for developers

**What is Windsurf?**
Anthropic's customer case study calls it a leading AI coding platform. Windsurf uses Claude to power its AI-native IDE (Integrated Development Environment) and Cascade, an AI agent that serves developers as an intelligent coding partner.

**Did early users keep using it?**
Windsurf says they did. The company initially worried that people would treat the platform as a novelty or demo. Its data instead showed very high retention, with users coming back daily. Some dropped their existing IDEs and switched to Windsurf full-time, earlier than the company had anticipated.

**Can people with no programming experience use it?**
Jeff Wang of Windsurf offered an internal anecdote. "I had our recruiters who've never programmed try it. They started building games right away. It just worked," he said. He added: "It gets all the right libraries, creates the files and folders, even writes the documentation. Anybody can be a developer with this." The case study says the platform has value both for newcomers and for experienced developers working on production codebases.

**Does Windsurf expect AI to replace developers?**
No. The company envisions AI amplifying developers rather than replacing them, and it believes software development will expand even as the developer's role may evolve. Anshul Ramachandran of Windsurf made the prediction directly: "AI won't reduce the number of developers. It will create more, working in partnership with AI to build bigger things faster."